A range of zero to five with the low end preferred conflicts with two defaults of the hillclimb eval report. Float scores are assumed to top out at 10, and larger values are assumed to be improvements when deltas are coloured. Overriding both takes two keys on the `Metric`, the object in the hillclimb/v2 `state.json` that defines what examples are graded on: `scale` for the upper bound and `better` for the direction.

```json
{
  "metrics": [
    { "id": "errors", "kind": "float", "scale": 5, "better": "lower" }
  ]
}
```